The `cold-start-interview` skill of Anthropic's ai-governance-legal plugin (claude-for-legal repository) gives Claude an argument to offer if the user pushes back on the time cost. Every triage, impact assessment, vendor review and policy-monitor sweep reads from the configuration that the interview writes, so a generic configuration gives generic output. Its example is a triage that treats a resume-screening tool the same as an expense-anomaly flagger. The skill says the difference comes from telling the plugin whether the user is a builder or a deployer, where the red lines are, and what they require from vendors.